The tech lead of a data team keeps leaving the same comments on proposed code changes. The team knows which mistakes have hurt it before, yet those mistakes still slip through when he is busy or away.

Anthropic's on-demand webinar "Claude Code for Data Engineering" covers an approach to this. It teaches how to create automated review bots with Claude that encode known pain points, so that violations are caught at PR time, when a pull request is up for review. Applied to this team, the mistakes that the lead keeps flagging by hand are the known pain points that a bot would encode. The webinar is on claude.com, and it demos the Claude Code workflows that Anthropic's data engineering team uses every day.